A plant controller at a machine shop keeps order data in one system, maintenance history in another, and production counts in a shared folder of spreadsheets. She wants one place where all of it lines up.

The data-consolidate skill in Anthropic's Claude for Manufacturing plugin, published in the anthropics/claude-plugins-official GitHub repository, does this job. It joins the plant's scheduled exports and connector data into one working dataset. From the ERP (the plant's business system) it takes items, sales orders, production work orders, purchase orders, inventory, routings and closed-job operation actuals. From the CMMS (the maintenance system) it takes assets and maintenance work orders. It also reads the MES (production system), historian, quality and planning files that land in the Microsoft 365 export folder.

The plugin is a reference implementation: it is not actively maintained or monitored, and it is provided AS IS, without warranty.